**Q: My teammate insists our MCP server has to issue access tokens itself, in the same deployment. I'd rather keep that job elsewhere. Who's right?**

You are free to keep it separate. In Model Context Protocol (MCP) authorization, specification version 2026-07-28, tokens come from the authorization server. That role interacts with the user if necessary and issues access tokens for use at the MCP server, which acts as the resource server. The authorization server may be hosted together with the resource server, as your teammate suggests, or it may be a separate entity, as you prefer. Its implementation details fall outside the MCP specification's scope, although it must implement OAuth 2.1 and offer a supported discovery mechanism.